**Once a Claude API stream is running, how does the server tell me something broke if the status line is long gone?**

It sends an error event within the stream. The API answered with HTTP 200 when the stream began, so the error you receive shows that 200 as its status or has no status at all. As a result, a branch written for a single HTTP status won't match it, and neither will a branch for one error code's class. Catch the SDK's stream error type (`APIStatusError` in Python) and look at `error.type`. Its values are the types documented for HTTP errors, for example `overloaded_error`, which Python code tests with `e.type == "overloaded_error"`.